# Briefing for a Primary Owner: what you are approving when you add the key

You have been asked to add our Azure Key Vault key to Claude Enterprise as a customer-managed encryption key (CMEK). On Claude Enterprise, an Owner or Primary Owner does this, so here is what the action commits us to.

**It is permanent.** After the key is added, it can't be removed from the organization, and a different key can't take its place.

**The key must survive.** Should anyone delete it from the vault, Anthropic can't recover the data that it protects.

**Everyone is affected.** Adding the key turns off or changes some features for every user in the organization. If you want to see those effects before committing, try CMEK in a separate organization first.

**Protection starts at that moment.** The key covers data written from the time it is added onward.

When you decide to proceed, the work happens in claude.ai. Go to **Organization settings**, open the **Data and privacy** page at `https://claude.ai/admin-settings/data-privacy-controls`, and find **Encryption keys**. Click **Add key**, type a **Display name**, and select **Azure Key Vault**. You then select a checkbox confirming that you have read the CMEK documentation and click **Continue**. The next step takes the key details from Azure, and clicking **Add** submits them.

One task remains afterward. Tell our users which features changed. Drafting that message in advance means it can go out as soon as the key is in place.